`"Resource": "*"` is the resource value that an IAM policy statement needs in order to grant the two rate limit increase actions on Claude Platform on AWS, `aws-external-anthropic:ListAccountRateLimitIncreaseRequests` and `aws-external-anthropic:CreateAccountRateLimitIncreaseRequest`. Both actions are account-scoped, so a statement written for workspace ARNs doesn't grant them, even when it uses a `List*` or `Create*` wildcard. The `AnthropicFullAccess` managed policy already grants both. With any different policy, other AWS managed policies included, read the policy document and confirm that each action is allowed by such a statement.